**Go developer here. I left `InjectionLocation` empty on an environment variable credential, figuring it was optional, and our self-hosted Claude Managed Agents server rejected the request. What does it want?**

On a self-hosted server the field is mandatory, and only one value passes. In JSON it looks like this:

```json
"injection_location": {"header": true}
```

Leaving it out or sending a different value gets a `400` error that names the field, which is the rejection you saw.

`InjectionLocation` is the spelling in Go and C#. Java and PHP call it `injectionLocation`, and the JSON name is `injection_location`. The required value matches how the egress gateway works: it writes the credential's real value only into a request header, never into a URL or a body.